**SKILL.md**

`SKILL.md` is the file at the heart of a skill, which is a folder containing that file. It has two parts with separate jobs. The frontmatter, at the top between `---` lines, says when the skill triggers. The body, which follows, says what to do. In Claude Code, a skill named `secure-api-review` could have frontmatter that points to API endpoint work and a body that lists the security rules to apply.